**Do I need to turn tracing on explicitly when I register an OpenTelemetry destination with the Claude API, or can I skip the `traces` block?**

You can skip it. On `POST /v1/organizations/telemetry_destinations`, `traces` is optional, and leaving it out gives every trace setting its default. The object holds four settings: `content_mode`, `enabled`, `endpoint_url`, and `max_content_bytes`.

The setting that controls whether the destination receives traces is `traces.enabled`, and it defaults to true on create. Unlike the other three settings, it cannot be null. To create a destination that doesn't receive traces, send `false`:

```json
{
  "endpoint_url": "https://gateway.example.com",
  "workspaces": { "type": "all" },
  "traces": { "enabled": false }
}
```